Airtree's company-specific insights Skill for Claude Cowork is a second automation the venture firm uses alongside its board meeting preparation Skill. As Partner Jackie Vullinghs described it to Anthropic, this Skill pulls in details about a particular portfolio company, adding business model context, key financial metrics, the competitor set, and recurring watch items specific to that company.